Claude for Word, the add-in that brings Claude into Microsoft Word on Pro, Max, Team, and Enterprise plans, can summarize counterparty redlines, the revisions that the other side made to a contract, and flag those worth pushing back on. An example prompt is "What did the counterparty change, and which revisions are dealbreakers?" Counterparty files can hide instructions that manipulate the add-in (prompt injection), so use it only with trusted documents and review any confirmation request carefully.